**How many workspaces can one organization have?**

*We spin up a workspace per project in the Claude Console and have piles of old ones. Is there a ceiling, and do the dead ones eat into it?*

A Claude Console organization has a limit of 100 workspaces, and archived workspaces don't count toward it. Archiving a finished project's workspace therefore frees a slot. An admin can do that through the Admin API, which in the Python SDK (`anthropic>=1.1.0`) looks like this:

```python
client.beta.organization.workspaces.archive(workspace.id)
```

Be sure the project is really over first. Archiving is permanent and revokes every API key in the workspace, so confirm the workspace's name before you run the call against your real organization.